**I assumed plugin commands were a Cowork and Claude Code thing. Are they just unavailable in regular Claude chat?**

They're available in chat too, but they arrive in a different form. A Claude plugin's commands are named actions. In Cowork and Claude Code, you run one by typing it:

```
/plugin-name:command
```

In chat on claude.ai or the desktop app, a command loads as a skill. Type `/` in the message box and you'll find the plugin's commands in the same menu as skills, where you can select one. If a command uses one of the plugin's connectors, connect it before you run the command.